**Q: Since the Sentry token sits in a Managed Agents vault and the agent can't see it, the agent's powers are automatically restricted too, correct?**

No. A vault in Claude Managed Agents keeps the token out of the sandbox, but the agent can still do anything that the OAuth grant and the enabled tools allow. Those two things set the limits.

Anthropic's Sentry triage quickstart, in the claude-quickstarts repository, keeps both read-only. The grant is what the user approved on Sentry's consent screen, which is **Inspect Issues & Events** and **Seer** only. The agent's `mcp_toolset`, the configuration that determines which MCP tools it has, is fail-closed with four tools enabled. Because of that, tools that Sentry adds later do not appear to the agent.